**We're writing one shared config for our code-scanning agents, some on Claude Fable 5.1 and some on Claude Opus 5.5. Can both just use `low` effort?**

Set effort per model, because the two reacted very differently on Anthropic's internal defect-search benchmark (130 planted defects across about 22 million tokens, on Claude Managed Agents, scored by mean F1, a balance of precision and recall). Claude Fable 5.1 alone lost only 1.8 points going from `high` to `low` (95% interval 0.8 to 2.8). Claude Opus 5.5 alone went from 0.850 at `high` to 0.827 at `medium`, then fell to 0.489 at `low`. Compare prices too: Claude Fable 5.1 at `high` cost $716 USD per run and scored 2.0 points above Claude Opus 5.5 at `medium`, which cost $200 USD.